**Can Claude Code be installed with optional dependencies turned off?**

*Our setup passes `--omit=optional` to npm to stay lean. Claude Code says its native binary isn't installed. Rerunning `install.cjs` did nothing. Doesn't it fall back to JavaScript?*

It doesn't. The `@anthropic-ai/claude-code` package delivers the native binary only as an optional dependency, and no JavaScript fallback exists when it is skipped. Running `install.cjs` again can't help either, since it can't place a binary that was never downloaded.

Turn optional dependencies back on:

- **npm:** remove `--omit=optional` from the install command.
- **pnpm:** remove `--no-optional`.
- **yarn:** remove `--ignore-optional`.
- **`.npmrc`:** make sure it does not set `optional=false`.

Then reinstall Claude Code so the platform package gets downloaded.